A credit from a vendor should stay visible in the books and stay tied to the vendor that issued it. It is therefore entered as a negative bill against that same vendor, and it is never quietly subtracted from an invoice it has nothing to do with. This is how Claude is told to handle a credit memo under the coding rules of the ap-processor skill in Anthropic's small-business plugin.